**Claude Desktop on AWS, Google Cloud, and Microsoft Foundry: One App, Three Surfaces**

Until June 22, 2026, organizations that used Claude Desktop through AWS, Google Cloud, or Microsoft Foundry had access to only two parts of the app: Claude Cowork and Claude Code. On that date Anthropic announced that these customers now get the full Desktop experience, which brings chat alongside the other two in a single app. In Anthropic's words, "one deployment covers every role."

Anthropic calls the three parts surfaces and explains each by the kind of work it serves. Chat is meant for quick answers and for thinking through a problem. Claude Code is aimed at engineers who want agentic coding without living in a terminal. Claude Cowork is for the work that people would rather hand off. As Anthropic describes Cowork, Claude researches across approved sources, works with files that are already on the device, builds the deliverable, and surfaces the results once it is done.

Placing the three surfaces in one app does not mean that every employee receives all of them. Chat, Claude Cowork, and Claude Code each have their own policy key, a separate setting with which administrators decide who gets which surface and when. Anthropic gives the example of providing chat and Claude Cowork to non-technical teams and Claude Code to engineering, then broadening access as teams adopt each surface. An organization's hard-deny rules apply across every tab of the app.